**Image resizing before upload in Claude Code**

Image resizing in Claude Code is a step that happens before an image is uploaded, and its purpose is to prevent API size limit errors. Claude Code began doing this in version 1.0.28, released on June 24, 2025. The command `claude --version` reports whether an installation has reached that version.